Two kinds of admin key on Claude Platform are shut out of Safety Cases: those created before the beta Safety Cases API became available to the organization, which never catch up, and those of a test organization. Other Console Admin API keys that an organization admin creates during availability come out ready to list, read, and respond to cases, with nothing to choose along the way. The scopes attached automatically are named `read:compliance_review_cases` and `write:compliance_review_cases`.